Marta maintains a shared repository where a script rejects Claude Code prompts that exceed a length limit. Whenever someone pastes a huge log, the rejection notice repeats the entire paste and buries her one-line explanation.

Her script is a `UserPromptSubmit` hook, which Claude Code runs on a submitted prompt before Claude processes it. By default, the block message ends with `Original prompt:` followed by the submitted text. Printing JSON with `"suppressOriginalPrompt": true` inside `hookSpecificOutput` leaves that text out:

```json
{
  "decision": "block",
  "reason": "Prompt is too long",
  "hookSpecificOutput": {
    "hookEventName": "UserPromptSubmit",
    "suppressOriginalPrompt": true
  }
}
```

The flag works whether the hook blocks with `decision: "block"` or by exiting with code 2. It changes only the message Marta's colleagues see. The prompt can still appear in local files such as the session transcript and the prompt history.